**Q: We're planning to expand abroad. Where does employment-legal fit, and what are these "reference skills" I see listed?**

Anthropic's Employment Counsel Plugin (`employment-legal` in anthropics/claude-for-legal) handles international expansion with two commands:

```
/employment-legal:expansion-kickoff [country]
/employment-legal:expansion-update [country]
```

`expansion-kickoff` starts expansion planning for a new country, and `expansion-update` updates a tracker that is already in progress.

The reference skills are `internal-investigation` and `international-expansion`. They carry the detailed frameworks and templates, and the per-mode skills, meaning the individual commands such as the two above, load them as needed. The README also requires outside counsel engagement before country-specific legal advice is produced for a new jurisdiction.